While reviewing logs, a network administrator at a school district spots a chat rename from IP address `0.0.0.0` with user agent `UNKNOWN`. It is attributed to a teacher, and he wonders whether her account was hijacked.

The entry is a `claude_chat_updated` activity from the Claude Compliance API activity feed (GET `/v1/compliance/activities`), and its `acted_through` field is the thing to check. That field names the software known to have made the update on the actor's behalf. The value `claude_tool` means the chat was renamed through Claude's built-in tool for renaming chats. In that case the actor is the chat's owner, and the IP address and user agent are placeholders, exactly `0.0.0.0` and `UNKNOWN`.

One question stays open. `claude_tool` does not show whether the owner asked for the new name or approved it, so only the teacher can tell him that.